**Making Claude Cowork follow your own briefing standards**

After working through a morning briefing with Claude Cowork and giving feedback, a user can make those standards carry into later runs. It takes a short conversation and a request like this one:

```
Make what we've done in this task so far into a skill, or edit the /start skill with my feedback.
```

The result is either a new skill of the user's own or a customized version of `/start`, the briefing skill that the Productivity plugin provides as a starting point.